A data-analysis product runs generated scripts inside a sandbox with limited networking, and some of those scripts call Claude. One script receives a refusal, picks up the credit token that came with it, and resends the request to another model. The API answers with a 400 `invalid_request_error`:

```text
fallback_credit_token: cannot be redeemed from a sandbox with restricted network access; retry without it
```

The script is trying to use fallback credit, the beta Claude Platform feature (header `fallback-credit-2026-07-01`) that lets a refused request be retried on a different model without a second charge for caching the conversation. The error concerns where the retry came from: code in a sandbox with limited networking sent it, and the token can't be redeemed from there.

The fix is to retry without the token. The developer can have the script catch this message, remove `fallback_credit_token`, and send the request again.